**Q: There's a fill-in-the-blank sentence in the first lesson of "AI Fluency for builders". What is it, and what's the point of it?**

The sentence is: "If AI could handle ___, I could spend more time on ___, which is where the most important decisions get made."

In this Claude Academy course, you complete it during the self-reflection part of the builder brief exercise, in writing and before opening any AI tool. A builder brief is the reusable context document you give AI at the start of a project.

The lesson's reflection comes back to your answer. It asks what the completed sentence revealed about where your energy is going versus where it should be.